Work reaches an agent in the Claude Managed Agents beta either with the create request or after it. The first route places the opening event in `initial_events` (`initialEvents` for Java and PHP, `InitialEvents` for C# and Go). When the session already exists, Python code passes its ID and an event carrying the task text:

```python
client.beta.sessions.events.send(session.id, events=[{"type": "user.message", "content": [{"type": "text", "text": "List the files in the working directory."}]}])
```

The event type that carries the instruction is `user.message`, and the method is `client.beta.sessions.events.send`.